**Archiving versus deleting vaults and credentials**

Archiving a vault or credential on a release of self-hosted Claude Managed Agents earlier than 0.20.0 may not have cleared its secrets. They can stay in your database or secret manager. Delete anything you archived before 0.20.0 to avoid that. The timing is flexible, since the deletion can happen either before or after the upgrade.